Models earlier than Claude Opus 4.7 take computer use screenshots of up to 1,568 pixels on the long edge and approximately 1.15 megapixels in total. This Python function computes a scale factor that satisfies both limits and never exceeds 1.0. The application multiplies width and height by it and resizes the capture before sending.

```python
import math

def get_scale_factor(width, height):
    long_edge = max(width, height)
    total_pixels = width * height
    long_edge_scale = 1568 / long_edge
    total_pixels_scale = math.sqrt(1_150_000 / total_pixels)
    return min(1.0, long_edge_scale, total_pixels_scale)
```